**Embedding model for chunked docs? And for images/video? Pairing with Claude.**

These are two different models, both from Voyage AI, since Anthropic does not provide an embedding model itself. An embedding is a numerical vector that lets you compare content by semantic similarity.

When you retrieve at the chunk level (pieces of a longer document) and at the document level, use `voyage-context-4`. When the content to embed includes text, images, and video, use `voyage-multimodal-3.5`.

So a knowledge base of long manuals split into chunks points to `voyage-context-4`, while a media library that mixes captions, pictures, and clips points to `voyage-multimodal-3.5`.